`active` is the value that a Claude API key's `status` takes when a disabled key is turned back on. A script that re-enables a key can look for `"status": "active"` in the returned object. The call that makes this change is Enable API Key, `POST /v1/organizations/api_keys/{api_key_id}/enable`, in the beta organization API. It does not apply to archived or expired keys, and a disabled Admin API key is re-enabled only in the Console.